Before every show, a regional theatre's technician loads cues into an aging lighting program that offers no API, compares them with a spreadsheet, then eyes the preview window to confirm the stage looks right. A developer on the board wonders whether any of this can be automated.

It matches the cases that justify Claude Platform's computer use tool, which lets Claude work a full desktop from screenshots using mouse and keyboard actions. The tool is meant for arbitrary GUI interaction that more specific tools can't reach: legacy software without an API, visual verification steps, and workflows spanning multiple desktop apps. The theatre's routine has all three.

```json
{
  "tools": [{ "type": "computer_toolset_20260801" }]
}
```

The developer should plan for the pace. Computer use is the slowest option, since Claude typically needs a new screenshot after each batch of actions.